The Slack page, the organization-wide root of the Claude Tag admin settings, is the sole source of settings for Claude Tag in a channel shared across Slack Enterprise Grid workspaces. Where Claude Tag answers in such a channel, access bundles, instructions and memory at the workspace or channel level do not reach it. No per-channel override exists for these grid-shared channels.